**Review comments on a bootstrap script for a second tunnel VM**

The pull request adds a second host to a Docker Compose deployment of MCP tunnels for Claude Platform (research preview). The tunnel was installed with programmatic access, and the `mcp-tunnel/` directory has already been copied to the new VM. The submitted script:

```bash
cd mcp-tunnel
# TODO: get a separate token and certificates for this host
docker compose up -d
```

**Comment 1: delete the TODO.** Replicas don't need their own credentials. The tunnel token and certificates from the first host work on all of them. Adding a VM takes three steps: copy the directory, set `TUNNEL_TOKEN`, start the stack.

**Comment 2: the export is missing.** The compose file expects `TUNNEL_TOKEN` in the host environment and has no fallback for it. This script starts in a new shell, so it has to set the variable itself. The same holds for anyone who opens another session or works on the VM after a reboot.

**Comment 3: read the token from the right place.** In the programmatic flow the value is `$(sudo cat data/tunnel-token)`. A manually provisioned tunnel would instead use the token copied from the Claude Console.

```bash
cd mcp-tunnel
export TUNNEL_TOKEN=$(sudo cat data/tunnel-token)
docker compose up -d
```

**Comment 4: add a verification step to the description.** The end-to-end check is a call to an upstream MCP server, meaning a server listed under the proxy's `routes`, made from Anthropic's side. This deployment still runs the sample server on the `echo` route, so the URL to call is `https://echo.<your-tunnel-domain>/mcp`.